"Loop engineering: Getting started with loops" is an article about Claude Code written by Delba de Oliveira and Michael Segner and published on June 30, 2026. It explained how the Claude Code team defines agentic loops, meaning agents that repeat cycles of work until a stop condition is met. The piece covered four types in sequence, turn-based, goal-based, time-based and proactive loops, and gave practical guidance on when to use each one.